A product manager is comparing models for an agent that must operate several systems and also make judgment calls. He asks what a team with that experience valued.

Zingage, an AI agent platform for home care, evaluated Claude Sonnet 4.5 and Claude Opus 4.5 and found Sonnet the best balance for most workflows. Anthropic's case study says Claude stood out for structured tool calling, the way a model invokes outside systems. It gave Zingage the precision to orchestrate across an electronic medical record (EMR), a phone system and multiple communication channels while keeping protected health information (PHI) properly contained. The study also credits contextual reasoning, which let Zingage build agents that weigh genuine tradeoffs instead of pattern-matching to the most common response. Its example is whether to contact a dementia patient's family or silently restaff the shift.